While teaching himself Terraform on a weekend, a freelance developer named Diego wants to look at just a few limit entries to learn their shape. He also wonders whether leaving the setting out later would cut his results short.

In the Anthropic Terraform provider, which is in public beta, the `anthropic_workspace_rate_limits` data source accepts an optional Number argument called `max_items`. It sets the maximum number of items to fetch. For his first look, Diego asks for three at most:

```hcl
data "anthropic_workspace_rate_limits" "sample" {
  workspace_id = var.workspace_id
  max_items    = 3
}
```

Leaving it out truncates nothing. When `max_items` is unset, all items are fetched, and the value 0 has the same effect. For the complete `items` list he can either delete the line or write `max_items = 0`.